The Lorikeet plugin for Claude includes four tools for guardrails and message checks on its marketplace listing:

```
list_guardrails
list_agent_guardrails
get_guardrail
list_message_checks
```

Three of them have "guardrail" in their names and one has "message_checks". Lorikeet is the platform that, by its own description, gives complex and regulated businesses AI agents that work across voice, chat and email.